The `tools` and `mcp_servers` arrays sent to `sessions.update()` in Claude Managed Agents (beta) are full replacements. They are not merged with what the session already has, so the array in the request becomes the complete list. Sending a `tools` array with one entry leaves the session with that single entry. Appending a tool takes three steps: `GET` the session, modify the array by adding the new entry, and `POST` the whole array back while the session is `idle`.